**Top-level fields of a Get Messages Usage Report response**

Get Messages Usage Report (`GET /v1/organizations/usage_report/messages`) answers a successful request with status 200 and a JSON object, `BetaMessagesUsageReport`, that has three top-level fields:

- `data`: an array of time buckets, the intervals into which usage is aggregated.
- `has_more`: a boolean that says whether more results exist.
- `next_page`: a cursor string for the following page, or `null` when `has_more` is false.

This Claude API endpoint is part of the legacy Usage and Cost API. New integrations should use `GET /v1/organizations/analytics/usage`.